**Q: After the first scan, does Claude Security reread the whole repo or only the diff? How can I tell which one happened?**

Either is possible, and Claude makes the choice. For each follow-up scan, Claude Security (beta, Enterprise plans) checks for changes, reviews them, and works out how much to scan from their risk, their complexity and your scan effort. Your settings, the scope, and how long it has been also affect whether it runs a full scan or an incremental one.

To see what it did, open the Activity tab. It shows whether the scan was full or incremental, along with the specific changes that were scoped.